Gabriel, an identity administrator, is choosing a session length for the company's Claude Code sign-in. He worries that a short one will interrupt people all day, and he also asks what a contractor sees once her account is removed.

In Claude apps gateway, the self-hosted service that authenticates developers through the corporate identity provider (IdP), session lifetime is `ttl_hours` in `gateway.yaml`:

```yaml
session:
  jwt_secret: ${GATEWAY_JWT_SECRET}
  ttl_hours: 1
```

Sessions refresh silently before `ttl_hours` expires, so active developers don't repeat the browser sign-in each hour. When a refresh fails after the user is deprovisioned in the IdP, Claude Code prompts that developer to log in again. For the departing contractor, Gabriel deprovisions the account in the IdP. She holds no upstream API key or cloud credential, because those live only in the organization's infrastructure.